To take a set of changes from working copy to pull request, the anthropics/claude-code-action repository on GitHub keeps a short prompt for Claude with two stages. Verification comes before anything is committed: tests, typechecks and format checks. After those, Claude is told to commit, push and create the pull request. The prompt opens with "Let's commit the changes." and closes with "Then commit, push, and create a pull request." This instruction is stored in the repository's command file `.claude/commands/commit-and-pr.md`.